**Error-handling skeleton for `client.Messages.New` in Go**

*New to the Claude API and fairly new to Go. Could someone show a complete shape for handling failures from a message request?*

This skeleton for the Go SDK assumes that `client`, `ctx` and `params` are your SDK client, context and request parameters:

```go
_, err := client.Messages.New(ctx, params)
if err != nil {
    var apierr *anthropic.Error
    if errors.As(err, &apierr) {
        switch apierr.StatusCode {
        case 404:
            // bad model ID / resource
        case 429:
            // back off and retry
        default:
            // other API error
        }
    } else {
        // transport-level error
    }
}
```

`*anthropic.Error` is the type the Go SDK returns for any non-2xx response from the Claude API. When `errors.As` matches it, the `switch` separates a 404, a 429 and all remaining statuses. The `else` branch receives failures at the transport level.